**Credential (Claude Managed Agents): definition and URL layout**

A credential is one individual secret stored inside a vault in Claude Managed Agents (beta). The vault is the container whose contents Anthropic manages on the developer's behalf. The URL layout reflects this containment, since every credential endpoint is nested under one prefix:

```
/v1/vaults/{vault_id}/credentials
```

Creating and listing use the prefix as it stands. Operations on a single credential add `/{credential_id}`, and some add a further suffix such as `/archive`.